**Q: Printing each chunk of my Claude stream in Java shows whole event objects. How do I get just the words?**

Each chunk in the Anthropic Java SDK is a `RawMessageStreamEvent`, and the generated text is nested inside it. Two `flatMap` steps reach it: the first keeps the content block delta events, and the second keeps their text deltas. With a synchronous `AnthropicClient` named `client` and a `MessageCreateParams` named `params`:

```java
try (StreamResponse<RawMessageStreamEvent> streamResponse =
         client.messages().createStreaming(params)) {
    streamResponse.stream()
        .flatMap(event -> event.contentBlockDelta().stream())
        .flatMap(deltaEvent -> deltaEvent.delta().text().stream())
        .forEach(textDelta -> IO.print(textDelta.text()));
}
```

The last step calls `textDelta.text()` to get each fragment and writes it with `IO.print`, so the fragments follow one another as they arrive.